The organization to link from in Anthropic's Verification Portal depends on why you're linking the cloud account. For a program, use the organization that has the program or is applying for it. To send user profile IDs, use the organization that creates your user profiles. When you have both purposes and they involve two organizations, ask your Anthropic account team which one to use.